An event-stream loop that approves each paused tool call without exception is something a Claude Managed Agents application should never ship. Consider a TypeScript job started on a schedule with no person monitoring it: if one of the agent's tool calls pauses for approval, the loop's reply should be `deny`, not `allow`. Such pauses can occur whenever the agent's toolset is configured with the `auto` permission policy, written as `permission_policy: { type: "auto" }`.